Server-side fallback, the beta Claude API feature that retries a refused request on another model, carries no extra charge. Billing works per attempt, where an attempt is one model's try at the request. Each attempt is priced at the model prices of whichever model ran it, so an answer written by the fallback model is charged at the fallback model's rates.